**`tool_use_id` shows whether a server call has a result**

`tool_use_id` links a result block to its call in a Claude Messages API response. For a `server_tool_use` block (a server tool call) or an `mcp_tool_use` block (an MCP connector call), look for a later block in the same response whose `tool_use_id` equals the call's `id`. If there is none, the call is unfinished, and the API runs it when the next request arrives. An async tool loop then reads `stop_reason` to choose what to send, with separate handling for `pause_turn`, `tool_use`, and any other value.